After asking Claude for a review of a GitHub pull request, for example with an `@claude review` comment, you can verify that the managed Code Review service took the request. Don't send a further request while a review is still running on the latest commit; let it finish first. The sign of acceptance is a check run named **Claude Code Review** titled **Code review queued...**, and that title becomes **Code review in progress...** when the review begins.